**Token counting: three async items in the total**

Token counting is supported for Claude API requests that use async tools, under the same rules that govern a Messages request. Three things specific to async tools are part of the number it returns. The first is the wait tool. The second is the text that the API adds to results. The third is any call that Claude still receives after a compaction summary.